**Handover memo: the self-hosted changelog watcher (Claude Managed Agents, beta)**

You are inheriting an agent that checks vendor changelogs through a scheduled deployment, meaning that a cron schedule fires and each firing creates a session. Four details could surprise you.

**The environment config looks empty on purpose.** The environment has `type: "self_hosted"`, and its `config` is only this:

```json
{"type": "self_hosted"}
```

Please do not add `networking` or `packages`, because those fields do not apply to self-hosted environments.

**The environment does not restrain the web tools.** Self-hosted environments place no limit on `web_search` or `web_fetch`, and the same holds for `unrestricted` networking. Only `limited` networking extends `allowed_hosts` to those two tools, and we do not have that setting here.

**Our restrictions live in the agent toolset.** `web_fetch` has an `allowed_domains` list of vendor sites, and `web_search` is off through `enabled: false`. A `blocked_domains` setting is also available per tool. These controls work in both environment types, so they would remain usable if the agent moved off self-hosted.

**Failed triggers show up in the run records.** Every trigger attempt writes a `deployment_run` record. To list the failed ones, call the paginated endpoint with the error filter:

```
GET /v1/deployment_runs?deployment_id=...&has_error=true
```

A successful attempt carries the `session_id` that it created. A failed attempt carries an `error.type` instead, such as `agent_archived_error`, `environment_archived_error`, `session_rate_limited_error` or `vault_not_found_error`.